Pi Security is a plugin listed in the Claude marketplace on claude.com, at claude.com/marketplace/plugins/pi-security. Its listing describes it in one line as an "Agentic product security platform" and offers an "Add to Claude" link, which opens in a new tab. Below that description, the listing names the tools the plugin provides to Claude, including tools for design reviews, findings and threat models.